A contractor building a virtual showroom for a furniture maker wants the chat panel and the control bar on screen the moment the page loads, before any call has begun. He asks whether the order of calls matters. According to the must-remember rules in the Zoom plugin's ui-toolkit/web skill, it does: with the Zoom Video SDK UI Toolkit, a pre-built video UI library, components must never be called before `joinSession`.

Components are the toolkit's individual UI pieces, displayed by methods such as `showChatComponent()` for the chat panel and `showControlsComponent()` for the control bar. `joinSession` is the method that starts the video session, so it comes first:

```javascript
uitoolkit.joinSession(document.getElementById("container"), config);
```

Here `uitoolkit` is the imported library and `config` holds the session settings. The contractor moves his component calls so that they run after this one.